Where do the two login values for the app come from? Marguerite, an IT generalist at a small accounting firm, asks this when she finds placeholder text in the settings file of her trial Zoom app. In the Hello World Zoom App quick start that ships with the Zoom plugin for Claude, the Client ID and Client Secret come from the Zoom Marketplace at marketplace.zoom.us. She opens her app there, goes to App Credentials, and copies both values into the project's `.env` file, replacing these lines:

```ini
ZOOM_APP_CLIENT_ID=your_client_id
ZOOM_APP_CLIENT_SECRET=your_client_secret
```

The Express backend needs them for OAuth. The `/install` route puts the Client ID into the Zoom authorization URL, and the `/auth` route joins ID and secret into a Basic `Authorization` header when it requests tokens from `https://zoom.us/oauth/token`. The Marketplace app must be of type "Zoom App".